On managed computers, an organization can disable local MCP servers and desktop extensions, and can stop Claude from using the machine, by setting a device policy for Claude Desktop in its device management (MDM) tool. The ability being stopped, Claude using a user's computer through Claude Desktop, starts out off anyway, and the gradual rollout means a Team organization may not have it yet. It is in beta and is controlled by Computer use in Organization settings > Capabilities.